Adding Anthropic's public beta Rust crate `anthropic` to a project can affect other dependencies in that project, and the reason is Cargo's feature unification. Three features spread this way. Two belong to serde_json and are turned on by the crate in every configuration: `preserve_order` and `float_roundtrip`. The third is on by default and forwards events to the `log` crate if no `tracing` subscriber is installed; it is the crate's `log` feature.